**What attack does PKCE stop, and do I still need a secret for it to work?**

PKCE, short for Proof Key for Code Exchange, is aimed at authorization code interception, where an attacker grabs the code that the OAuth server returns after a user authorizes an app. The PKCE guide in the Zoom plugin, part of Anthropic's anthropics/knowledge-work-plugins repository, states that PKCE prevents these attacks "without requiring a client secret". That property is what makes it suit public clients such as mobile apps, single-page apps and desktop apps, which have no safe place to keep a secret. The protection comes instead from a random `code_verifier` that the app generates and keeps to itself.